**Is Claude's browser use tool ZDR-eligible, and does Anthropic keep the pages it reads?**

Yes, the browser use tool (`browser_toolset_20260801`) on Claude Platform is eligible for zero data retention (ZDR), with one condition: restrictions apply to the models designated as Covered Models, so check whether the model you use is among them. As for page content, this is a client-side tool, meaning that your application runs the browser and carries out each action. Anthropic does not run browser actions, and it does not retain page content beyond standard API handling. The results that your application sends back in Messages API requests fall under that standard handling.